**I've saved a /decision-log skill in Claude Cowork. Can it run automatically on threads we've marked as decided?**

Yes, a scheduled task in Claude Cowork can run a custom skill for you. Ask Claude with a prompt like this:

```
Set up a scheduled task for weekdays at 5pm: check #marketing-ops and #leadership for threads with a :decided: reaction since the last run, run /decision-log on each, and append to decision-log.md in Decisions.
```

Each weekday at 5pm, the task runs `/decision-log` on newly marked threads and appends the entries to the log. If Decisions is a folder on your computer, keep the computer on and awake with the Claude desktop app open so Claude can access it.